An iPhone developer at a yoga studio chain has embedded Zoom classes in the studio's app. She has spent an hour hunting for a build setting that would shrink the download for customers.

She does not need one. For iOS apps using the Zoom SDK, the recommended method in the Zoom plugin's SDK Size Optimization guide (in Anthropic's `knowledge-work-plugins` repository) is App Store App Thinning. App Thinning delivers only the architecture slice, meaning the part of the app built for a given processor, that each device needs. It requires no manual configuration and happens automatically when the app is distributed through the App Store.

To verify it, she opens Xcode and goes to Window → Organizer → Archives → App Thinning Report. The guide's figure of about 107 MB for the Meeting SDK on iOS describes a universal build that contains all architectures.